**Q: I enabled the built-in browser for Cowork across our Enterprise org yesterday, and nobody has mentioned it. Shouldn't Claude have sent everyone a notification?**

No automatic notification goes out. On Enterprise plans, users aren't told when an owner turns on the Claude Cowork built-in browser, which is the browser Claude operates inside the Claude Desktop app. If you want people to know it's available, you may want to announce it through your own internal channels. The announcement can mention that the browser opens in the Claude side panel, needs no installation, and requires the desktop app to be open and online.